The research-brief rubric in the Claude Cookbook's example of Outcomes (Claude Managed Agents, beta) has three parts. The COVERAGE CHECKLIST sets a measurable bar for each of seven topics, such as a $/kW figure or a % of operating cost for demand charges. The CITATION CHECK is run on every `[n]` entry in the brief's Sources section. The OUTPUT FORMAT fixes the shape of the feedback that the grader agent returns to the writer agent.